**The tutor keeps forgetting its notes**

A math-tutoring product seeds a progress-notes document through Terraform, and the tutoring agent adds to it as lessons go on. After an infrastructure apply, the notes are back to the starter text.

The document is an `anthropic_beta_memory` resource, a memory document managed by the Anthropic Terraform provider. Agents edit such documents during sessions, so a configuration that also manages the content can write over their work.

For any document that agents own, tell Terraform to ignore changes to `content` by adding this block to its `anthropic_beta_memory` resource:

```hcl
lifecycle {
  ignore_changes = [content]
}
```

Decide per document. The progress notes belong to the agent and get the block. A curriculum outline whose text the developers want the configuration to control can go without it.